# Incident review: a nightly sync overwrote a Claude Tag Bundle's repositories

This hypothetical review concerns a job built on the Claude Tag API (beta, Claude Enterprise organizations only).

**Background.** A team kept a version-controlled file of the GitHub repositories that Claude could write to from Slack. A pipeline sent that file to a Claude Tag Bundle each night. Version-controlled lists and pipelines are the cases the API is meant for, as is read-only access to a repository, while a one-time change belongs in claude.ai.

**What happened.** The job read a write access list of `acme-labs/*` and `acme/api`. An admin then added `acme/web` in claude.ai. The job sent its two entries, and `acme/web` disappeared.

**Why.** An update replaces every list that the request contains and keeps the list it omits. Any repository missing from a sent list is removed, even one added in claude.ai after the list was read. The read-only list survived because the job never sent it.

**Repair.** Adding a repository means sending all current entries along with the new one. In Python:

```python
client = anthropic.Anthropic()

result = client.beta.organization.claude_tag.bundles.repositories.update(
    "capp_011CZkZjLP1cWxj5EtMmdgbq",
    repositories=["acme-labs/*", "acme/api", "acme/web"],
)
```

Sending `["acme/web"]` alone would have dropped the other two entries.

**A second risk found.** The stored file had never been checked against repository renames. After a rename, another repository can take the former name, and sending that stale name can grant access to the wrong repository.

**Actions.** The job now reads the Bundle's lists right before each update and refreshes the stored names from that read. The team added `acme/web` to the version-controlled file so that the next sync keeps it.